Omar runs operations for an industry expo hosted on Zoom Events. He wants his back-office system to create categories of admission, review them, revise them and retire the ones no longer offered.

Zoom Events calls these ticket types. The granular OAuth scopes reference, shipped in the Zoom plugin in Anthropic's knowledge-work-plugins repository, pairs each ticket type endpoint with a scope, which is the permission for that endpoint:

- List ticket types: `zoom_events:read:list_ticket_types`
- Create an event ticket type: `zoom_events:write:ticket_type`
- Update ticket type for an event: `zoom_events:update:ticket_type`
- Delete a ticket type: `zoom_events:delete:ticket_type`

Each of the four is also available with `:admin` added, as in `zoom_events:delete:ticket_type:admin`. Omar's system performs all four actions, so it needs all four scopes. The listing scope alone uses the plural `list_ticket_types`.